**The usage credits notice on a scheduled task**

A usage credits notice can appear on a Claude Code cloud scheduled task (research preview) whose model requires usage credits on your plan. In that case claude.ai can skip the task's next run and turn the task off. Both remedies are on the task's detail page. Turning the task back on lets it run using usage credits. To avoid that model's credit requirement, change the task's model first and then turn the task on.